In a Sarek samplesheet, a `status` of 0 marks a normal sample and 1 marks a tumor sample. That column, together with the tumor/normal pairing, is what to inspect when Mutect2 reports no variants. A failing BQSR step calls instead for a look at the genome's known sites, and with a non-standard reference it can be left out using `--skip_bqsr`. This guidance on the nf-core Sarek pipeline comes from the troubleshooting reference of the nextflow-development skill, in Anthropic's bio-research plugin.